**Training the deconvolution model on spatial data**

Once a CondSCVI reference model has been trained on single-cell data, the spatial dataset needs its own model, which Anthropic's bio-research plugin trains for a maximum of 500 epochs. Step 5 of the DestVI workflow in the plugin's scvi-tools skill registers the spatial object with `layer="counts"` and then passes it, together with the reference `sc_model`, to the method `scvi.model.DestVI.from_rna_model`.

```python
scvi.model.DestVI.setup_anndata(adata_spatial, layer="counts")
spatial_model = scvi.model.DestVI.from_rna_model(adata_spatial, sc_model)
spatial_model.train(max_epochs=500)
```